**Which Claude models did etoro pick for its new mobile app, and on what grounds?**

etoro selected Claude Opus 4.6 and Claude Opus 4.8, working through Claude Code, to write most of its new mobile app. The company's engineers made the first call in January 2026, according to Anthropic's case study. CEO Yoni Assia recalled, "We realized that Opus was good enough to do a big part of the initial building process." The case study says judgment was what set Claude Opus apart for the team. In Assia's words, "We feel it has the best taste and decision-making capabilities." That assessment is etoro's own view of the models it chose.